At a manufacturer of industrial pumps, a Java application drafts maintenance checklists, and management wants its Claude calls to go through Microsoft Foundry. The developer wonders whether that means abandoning the typed client she already uses. It doesn't: the Anthropic Java SDK supports Microsoft Foundry through the add-on dependency `com.anthropic:anthropic-java-foundry`. She keeps the base dependency and adds the new one at an identical version:

```kotlin
implementation("com.anthropic:anthropic-java:3.27.0")
implementation("com.anthropic:anthropic-java-foundry:3.27.0")
```

The add-on supplies `FoundryBackend`, an implementation of `Backend`, which is the SDK's type for platform-specific connections. It can be created with `FoundryBackend.fromEnv()` or with `FoundryBackend.builder()`. Either result is passed to `.backend()` on `AnthropicOkHttpClient.builder()`:

```java
AnthropicClient client = AnthropicOkHttpClient.builder()
    .backend(FoundryBackend.fromEnv())
    .build();
```